**Our integration test compares the byte count from `ls -l` in Claude's code execution container with the downloaded GIF, and they never match. Is the download corrupt?**

A gap of a few kilobytes is expected for that format. On the Claude API, supported image, video, and audio files produced in the code execution sandbox receive C2PA Content Credentials when downloaded through the Files API, and GIF is a supported format. The credential is a signed manifest embedded in the metadata, and it adds a few kilobytes. As a result, both the size and the checksum of your download differ from the copy inside the container, while the visible content is unchanged. Drop the test's assumption that a signed file equals the container copy byte for byte.